The SuperBooks connector links Claude to SuperBooks, bookkeeping software for freelancers and small teams, and lets Claude work on a user's books from that user's own account. With it, Claude can list and inspect transactions, fix a category or status, find unpaid or overdue invoices, look up or add customers, search receipts and documents, match a receipt to a transaction, and track time.